**Open-ended browsing, no fixed site list. How do I limit the damage?**

*The agent follows leads wherever they go, so I can't enumerate domains. Using Claude Managed Agents.*

Yours is the one case `unrestricted` networking is meant for in Claude Managed Agents (beta): the agent must reach sites that cannot be listed in advance. Whenever a list is possible, `limited` networking with `allowed_hosts` is the better choice.

Since anything in an unrestricted sandbox can leave it, take these precautions:

- Leave secrets and sensitive files out of the sandbox.
- Provide only the credentials the task needs, and never a Claude API key or access token.
- Consider changing the `bash` tool's permission policy from the default `always_allow`, which runs commands without approval, to `always_ask` or `auto`.
- Watch the session's events.